**Tracking which version of a skill members receive**

Following changes to the version of a skill that members get (its served version) takes two activity types in Anthropic's Compliance API feed. When an administrator or the skill's owner picks a version, when a saved version becomes the served one, or when an accepted library submission is published into the skill, the entry is `claude_skill_served_version_updated`. That type alone can miss a change, because a version that goes to members the moment it is saved may show up only under `claude_skill_version_created`. Skills that work as plugins use `claude_plugin_served_version_updated` and `claude_plugin_version_created`.